**The connector URL format for MCP tunnels**

The connector URL identifies one MCP server behind a Claude Enterprise MCP tunnel. It joins three parts: the route name, the tunnel domain shown on the tunnel's page in claude.ai, and the server's path. `https://docs.abc123.tunnel.anthropic.com/mcp` is an example, where `docs` is the route name and `/mcp` is the path. Servers don't share connectors, so each one gets its own custom connector with a URL assembled this way.